Two accounts exist on the Mac at a candle maker's workshop: the owner's, which has admin rights, and `agentsvc`, which runs the order-drafting agent's background process. The owner is about to create the folder where the agent's saved scent notes will be placed.

For memory stores in Claude Managed Agents (beta), the background process is the self-hosted worker, and on macOS the worker's user must own the `memory` directory on the data volume. The standard command is:

```bash
sudo mkdir -p /System/Volumes/Data/mnt/memory && sudo chown "$USER" /System/Volumes/Data/mnt/memory
```

`$USER` is the username of whoever types the command, so here it would name the owner. Since the worker runs under another account, that account's name replaces it:

```bash
sudo mkdir -p /System/Volumes/Data/mnt/memory && sudo chown agentsvc /System/Volumes/Data/mnt/memory
```